`modernize-transform` is a command in the Code Modernization plugin, which Anthropic publishes in its claude-plugins-official GitHub repository. It rewrites one legacy module in a target stack and pairs the rewrite with tests that prove the new code behaves the same as the old. Its arguments are:

```
<system> [module] [target-stack]
```

The command describes the job as one vertical slice of the strangler fig. Results are written to `modernized/$system/$module/`, where `$system` and `$module` stand for the system and module being transformed.